**Q: Resumed a deferred Claude Code session, got `stop_reason: "tool_deferred_unavailable"`, hook never ran. What does it mean?**

The tool behind the deferred call isn't available in the resumed session. A deferred call is one your `PreToolUse` hook paused earlier by returning `"defer"`, leaving it pending for a later `claude -p --resume <session-id>`. One example cause is an MCP tool whose MCP server isn't connected when you resume.

Your hook staying silent is expected: Claude Code doesn't fire `PreToolUse` in this case. To find out which tool is missing, read the `deferred_tool_use` field in the result, which names it. From there you can make the tool available and resume again, or drop the call.